**Q: I administer Claude Code for my team, and a colleague says our server-managed settings aren't reaching her machine. How can she find out why?**

Have her run `/doctor` or `/status`. Claude Code 2.1.248 added diagnostics for server-managed settings, and both commands show a line that covers two situations. One is a load failure, which the line explains. The other is that the settings were never fetched, and the line gives the reason: the session uses Bedrock, Vertex or a third-party provider, or it has a custom `ANTHROPIC_BASE_URL`. The same release also added a warning at startup when the settings fail to load, so ask whether she saw one when she launched Claude Code.